A district technology coordinator keeps a spreadsheet of teachers' complaints about AI tools. One got last year's schedule presented as this year's, another was given a book title that doesn't exist, and a third received a muddled answer to a hard multi-step question. He has been treating each as a separate glitch and wants categories that make sense of them.

Claude Academy's AI Fluency for K-12 Educators course lists four current limitations of generative AI, which is AI that creates new content: knowledge cutoff dates, the potential for hallucinations, context window constraints, and challenges with complex reasoning. The outdated schedule belongs under the knowledge cutoff, the nonexistent book under hallucination, and the muddled answer under complex reasoning. The coordinator can add a column with these four labels, including context window constraints for future reports, and show teachers which known limitation each problem reflects.